A head of security has two backlogs: alerts that her analysts struggle to interpret, and software weaknesses waiting to be fixed. Three Cybersecurity listings in the Powered by Claude directory on claude.com speak to these problems. For the alerts, the Arctic Wolf AI Security Assistant gives customers self-guided access to deeper security insights within the Aurora Platform. It combines the platform's data lake with expertise from Arctic Wolf's global SOCs (security operations centers). For the weaknesses, Cogent calls itself the world's first AI Taskforce for enterprise cybersecurity teams and says it fully automates the Vulnerability Management lifecycle. The third option is Hai, HackerOne's coordinated team of AI agents. HackerOne says Hai analyzes findings, prioritizes validated risk, generates actionable guidance and mobilizes fixes across workflows.